Curious how his motorcycle-maintenance assistant performs with a blank slate, a developer switches off note syncing on the worker and reruns the usual session. The agent's instructions still describe saved service history that is not on disk.

On self-hosted Claude Managed Agents (beta), he disabled memory support by giving `EnvironmentWorker` a special sync interval: `None` for `memory_sync_interval` in Python, `null` for `memorySyncIntervalMs` in TypeScript, or `-1` for `MemorySyncInterval` in Go. Such a worker downloads no memory stores and syncs none. A session with stores attached then runs without them, although its system prompt continues to describe them.

That setting is meant only for workers whose sessions attach no memory stores. For a blank-slate test, create the session without listing any store in `resources`.